Before a claim is mapped element by element, someone has to confirm which elements the jurisdiction actually requires, because the local pattern jury instruction (CACI in California or NYPJI in New York, for example) or the governing statute is what controls. A generic list is only a starting point. That rule opens the cause-of-action element templates used by the claim-chart skill in the litigation-legal plugin of Anthropic's claude-for-legal repository, which supply baseline element lists for securities, antitrust, employment, trade secret/IP and other causes of action.